**Q: My laptop has internet access, so the remote server in a Claude Desktop SSH session can stay locked down with no outbound network, correct?**

That won't meet the requirements. In an SSH session, Claude Code runs on the remote machine while you work in Claude Desktop on your computer, and the remote machine itself needs the network access that Claude Code requires. Make sure the server allows that access. If the remote machine runs Linux and needs a proxy or a CA certificate for its network access, you set the proxy or certificate for SSH sessions.